A school business manager is wary of free software that later produces surprise invoices. Before signing off, she wants to know how much each teacher can use the AI tool and whether heavy use could trigger a bill.

In Claude for Teachers for schools and districts, usage limits match those of individual Claude for Teachers accounts, and they come at no cost. Moving teachers into a district-managed organization therefore gives them the same limits that individual accounts have. On the billing question, overage billing is turned off by default. It stays off unless administrators opt in, so charges for extra use depend on a deliberate administrator decision. Anthropic offers Claude for Teachers free to qualifying U.S. K-12 organizations through July 30, 2028.